**`clear_at: "next_user_message"` for hidden tool output (beta)**

`clear_at: "next_user_message"` marks a `role: "system"` entry in `messages` as turn-scoped: the Claude API clears it once a later user message exists. The feature is in beta and requires the `mid-conversation-system-clear-at-2026-08-21` header. Products that collapse or hide tool output can use it with Claude Fable 5.1, which might otherwise run commands to "show" output the UI never displays. After each hidden tool output sent back, append this note:

```text
Only you see that command's output — the user's terminal shows at most a few lines of it. If the user needs to read any of it, put it in your reply.
```